`apiKeyHelper` is a Claude Code setting in the authentication and providers group. It generates the API credential using a command that you supply. The key can go in any settings file: `~/.claude/settings.json` for the user, `.claude/settings.json` for the project, `.claude/settings.local.json` for local settings, or the managed settings your organization deploys.